**My understanding is that the Ninout connector isn't just for making new forms, and that Claude can also look at forms we already have and at the responses. Is that correct?**

Yes, both are covered. Through the Ninout connector, the official connector for the platform behind Ask One, CREATIVE SURVEY, and Fan Fan Fan, Claude can analyze the structure and branching of existing forms. It can also aggregate and analyze collected responses, and that analysis happens directly in the chat once responses come in. A team with an existing questionnaire could, for example, ask Claude to walk through how it branches and then ask for the answers to be aggregated. Use requires an account for one of those three services and a contract for the Ninout MCP option.